At a crossword publisher, the developer behind a clue-suggestion tool sends `claude-sonnet-4-6` to the Claude API. The name carries no date, so he assumes it follows whichever Sonnet version is newest, and every Monday he reruns his whole set of test puzzles to catch a silent swap.

That swap does not happen. Starting with the Claude 4.6 generation, the dateless ID is the canonical model ID for its release, and it maps to one fixed snapshot of the model. Reading it as an evergreen pointer to the latest or best-performing version is a common misconception. Sending `claude-sonnet-4-6` reaches Claude Sonnet 4.6 with the same weights for the lifetime of that ID.

His Monday runs can still reveal something else: updates to the serving infrastructure around the model occasionally cause minor differences in behavior while the ID and weights stay unchanged.